**Q: How do I declare which arguments my tool accepts? Rust, `rmcp`, first MCP project.**

Write a struct for each tool's input and derive `serde::Deserialize` and `JsonSchema` on it. These structs describe the requests that Model Context Protocol clients send. The Rust weather server example defines two of them:

```rust
#[derive(serde::Deserialize, JsonSchema)]
pub struct MCPForecastRequest {
    /// Latitude of the location.
    latitude: f32,
    /// Longitude of the location.
    longitude: f32,
}

#[derive(serde::Deserialize, JsonSchema)]
pub struct MCPAlertRequest {
    /// Two-letter US state code (e.g. CA, NY).
    state: String,
}
```

`MCPForecastRequest` supplies coordinates to the `get_forecast` tool as two `f32` values. `MCPAlertRequest` gives the `get_alerts` tool a single string, a two-letter US state code such as CA or NY.